**How to add a "Stop" button and a job table to a Java app that runs Claude batches**

Suppose an internal web page shows translation jobs, each backed by a Message Batch: a set of Claude Messages API requests that run asynchronously and may take up to 24 hours. Users want to see the batches and stop one they no longer need. Two calls in the Claude Java SDK cover this.

**Fill the table.** Listing starts from `client.messages().batches().list()`. Chaining `.autoPager()` gives something to loop over with `forEach`, and each element is a batch whose fields can be read.

```java
List<String> rows = new ArrayList<>();
client.messages().batches().list().autoPager().forEach(b -> rows.add(b.id()));
```

**Wire the button.** The handler needs only the ID of the row that was clicked. It hands that ID to `cancel`, which answers with a `MessageBatch` for the batch being stopped.

```java
MessageBatch canceled = client.messages().batches().cancel(batchId);
System.out.println(canceled.processingStatus()); // canceling
```

**Choose the label.** Immediately after the call, the status on the returned object reads `canceling`. A label such as "Stopping" matches that value better than "Stopped". The page can refresh a row later with `client.messages().batches().retrieve(batchId)` and test `processingStatus().equals(MessageBatch.ProcessingStatus.ENDED)`; `equals` is required since the status is a class and not a Java enum.

**Handle the results.** Code that streams a batch's results should cover every outcome, including `response.result().canceled()`, and should match results to jobs by `customId()`, since their order is not fixed.